**Q: I'm new to Claude. Is an "artifact" just another word for a document Claude writes?**

No, the term is broader. Kevin Martin's claude.com article "How the Claude Code team uses Artifacts" (December 16, 2026) defines an artifact as "anything Claude makes for you." A document counts, and so do a dashboard, a prototype, and a small interactive tool. The Claude Code team's own examples show the range: a project tracker, a meeting brief, a timeline of product rollouts, a collection of event feedback, and a standing dashboard that pulls live data. The article groups all of these by how long they stay useful, not by their format.